A Go project hosted on `github.com` can still hit trouble in a Claude Managed Agents (beta) sandbox with `limited` networking if one of its dependencies lives on a host like `go.example.com`. That host is outside the well-known public module hosts that Anthropic lists. A version that was never cached is unavailable through the proxy, and a version not yet in `go.sum` can't be added there, while one already recorded skips the lookup. The cache-only behavior comes from `proxy.golang.org`, and the failed checksum lookup is a 404 from `sum.golang.org`.